**Adding a schema to old prefill code and getting a 400**

An existing integration on Claude Opus 4.5 ends each request with an `assistant` message containing `{`, so that Claude continues from that character. The team then adds a schema for the response, and the Claude API starts returning 400 errors whose `message` states why. The request now holds two things that Claude 4.5 and earlier models can't take together: a prefill (the final `assistant` message) and `output_config.format`, the setting for structured outputs. Removing the prefill and ending `messages` with a `user` message leaves structured outputs to enforce the schema.